A plant manager approves a new labor figure and notices that the confirmation doesn't mention the amount. An hour later the same amount is printed on an estimator's cost sheet, and she asks whether one of the two is a mistake.

Both are intended in the Claude for Manufacturing plugin. After a rate is written, its skills confirm it by name, for example "labor rate is confirmed in the plant profile", and not by value. Declining to restate a rate while including it still counts as echoing it: "I'm deliberately not restating either number … if `<rate>` and `<percent>` are current" restates both.

That rule governs the conversation, not internal documents. A rate on file from either route, an environment variable or the plant's rates file, is multiplied out and shown on internal artifacts such as the cost-basis sheet, because that is the point of a cost basis.